Dropping a block from a request and erasing it from storage are different operations, and the difference matters after sensitive or injected text has entered a Claude conversation. Claude's reasoning may echo that text, and there is no way to look inside the block to check or to trim it. The `"drop_block"` value of `thinking.block_binding.prefix_mismatch_behavior` leaves the saved history as it is. To be rid of the text, delete the affected `thinking` and `redacted_thinking` blocks from the history you keep.